**Prefixed versions in the MCP Registry**

A prefixed version is a version string such as `v1.0`. The MCP Registry, currently in preview, lists this type as allowed for Model Context Protocol (MCP) servers but does not list it as recommended. Its recommendation is semantic versioning, with strings like `1.0.0` in the `version` field of `server.json`.